Farah, a data analyst at a regional newspaper, submitted a group of archived articles for Claude to summarize. Now she needs to pull the summaries into her own tools and wants to know what format they will arrive in.

Her group is a Message Batch, the Claude API's name for a batch of Message creation requests sent together. The endpoint Retrieve Message Batch results streams the results of a Message Batch as a `.jsonl` file:

```
GET /v1/messages/batches/{message_batch_id}/results
```

She replaces `{message_batch_id}` with the identifier of her batch. Since the results come as a streamed `.jsonl` file, Farah writes her import step to read that format. The `/results` suffix matters: the same path without it retrieves the Message Batch itself, which is the call used to poll for completion.